**Comparison: two kinds of lookup tools in the Zip plugin for Claude**

The Zip plugin in the Claude Marketplace gives Claude a set of tools, which are named operations for working with a user's account on Zip, a procurement platform. The marketplace listing shows them as one alphabetical list, but many of the names can be sorted into two kinds.

**Documents and transactions**

The first kind is named for records produced in the course of buying and paying. The plugin's listed capabilities include looking up vendors, agreements, purchase orders, invoices and credit memos in Zip, and several tool names line up with that work:

`get_agreement`, `get_invoice`, `get_credit_memo`, `get_change_order`, `get_item_receipt`, `get_payout`, `get_cash_back`, `get_payment_terms`, `get_product`, `get_attachment`, `get_attachment_download_url`

**Company settings and configuration**

The second kind is named for the way a company has organized its Zip account:

`get_department`, `get_location`, `get_gl_account`, `get_category`, `get_expense_category`, `get_currency`, `get_item_account`, `get_permission_group`, `get_field`, `get_options_for_field`, `get_lookup`, `get_lookup_option`, `get_context_library`

In `get_gl_account`, GL refers to the general ledger.

**How the two differ in use**

A question about a particular invoice, credit memo or vendor agreement belongs with the first kind. A question about a department, a currency, an expense category or the options available for a field belongs with the second.

**Names that are easy to confuse**

Every tool above begins with `get_`, and some pairs look alike while being separate entries. The plugin lists both `get_category` and `get_expense_category`, both `get_lookup` and `get_lookup_option`, and both `get_field` and `get_options_for_field`. Likewise, `get_attachment` is distinct from `get_attachment_download_url`, and `get_item_receipt` is distinct from `get_item_account`.